**A teammate wants to look at which Claude accounts are tied to our app. What permission does she need in the Console?**

She needs the Admin role. With it, she goes to the OAuth apps page of the Claude Console at `https://platform.claude.com/customers/oauth-apps` and opens your app.

The records she's after are sign-in connections, each one a lasting link between the app and a user's Claude account under signing in with Claude (a Beta Service). Two of the app's tabs show them. **Overview** lists active connections in its **Linked customers** section, while **User events** lists sign-ins from the last 28 days, each with its **Connection ID** if it has one.